The retention you give your customers decides what you must arrange first on Claude Platform. With standard data retention, you can offer any model and need no terms for zero data retention (ZDR). Giving end customers ZDR is different on certain models: their requests must carry the ID of a user profile, the record that separates each customer's traffic, and offering ZDR in promptable offerings has a prerequisite of its own, the ZDR terms.